Suppose a Claude Managed Agents (beta) agent runs on `claude-sonnet-5-6` and consults `claude-opus-5-6` mid-turn for guidance. The consultations are charged at Claude Opus 5.6 rates, since pricing follows the model that gives the advice. The developer finds those tokens in two places: the usage of the advisor thread and the totals for the session. No setting is needed to cache the advisor's prompts, because advisor-side prompt caching is automatic.